An organization can give the Plugins in one of its own plugin marketplaces a shared organization-wide installation setting by setting a default on the marketplace. The default reaches every Plugin there that lacks a setting of its own, and Plugins added afterward are covered as well. In the Claude API, the request that sets this default names the marketplace by ID:

```
POST /v1/organizations/plugin_marketplaces/{marketplace_id}
```

The endpoint is called Update Plugin Marketplace.